**claude-opus-5-5 as Claude Code's default on Agent Platform**

`claude-opus-5-5` is Claude Code's primary model on Google Cloud's Agent Platform (formerly Vertex AI) when no model is pinned. Under the same condition, Claude Code uses its default Claude Sonnet model for background tasks. Both should be enabled for the project in Model Garden, the part of the Google Cloud console where each model has a card with an Enable button.